Marketers using a landing-page builder type a request, watch files change unannounced, and often read only the last message. The builder's developer wants Claude Fable 5.2 to announce its plan and finish with a usable summary.

With a human directly in the loop, this system prompt text fits:

```text
Before you start, say in a line what you're about to do; brief updates while you work help the user follow along. Close with a short recap that stands on its own (what you found, what you did, and what's next), so a reader who only sees the last message has the full picture.
```

In Anthropic's coding tasks, Claude Fable 5.2 wrote a message before its first tool call in every run with this text. Output tokens per task rose by roughly 20 percent. The text goes into new conversations only.